**Richer error information in the Anthropic C# SDK**

C# code that handles failed API calls got more to work with on 2026-11-04, when the Anthropic C# SDK shipped exception classes for HTTP statuses and API error codes, along with error details types and new error type values. The request and workspace IDs became readable as `RequestID` and `WorkspaceID` on `AnthropicApiException`. `ErrorCode`, `Details`, `ApiMessage`, `Type` and `Body` appeared on `AnthropicServiceException`. Listing workspaces also picked up an `ids` filter. All of this arrived in release 13.5.0.